**Tag key requirements are set in claude.ai**

The claude.ai tags page is where an organization owner makes a project tag key required on newly created projects, allows a tag key on chats and sessions, or requires it on new ones. The Claude Admin API (project tags beta) doesn't say which tag keys are required. An Admin API key with the project tag scopes can remove a required key's value from a project, whereas people working in claude.ai can change that value but not remove it.